A computer science student wants video meetings inside the website of his hiking club and is unsure what order the calls go in. The Zoom Meeting SDK for Web follows a three-step workflow, as laid out in the `zoom-meeting-sdk-web` skill of the Zoom plugin in Anthropic's knowledge-work-plugins repository.

First, the page gets a signature from the backend. Second, it calls `init()` to set up the SDK. Third, it calls `join()` to enter the meeting. Both `init()` and `join()` report how they went, either through success and error callbacks or by resolving a Promise. Client View, the full-page option, uses callbacks, while Component View, the embeddable option, uses Promises:

```javascript
await client.init({
  zoomAppRoot: document.getElementById('meetingSDKElement'),
  language: 'en-US',
});

await client.join({
  signature: signature,
  sdkKey: SDK_KEY,
  meetingNumber: '1234567890',
  userName: 'User Name',
  password: 'meeting-password',
});
```

In Client View, he places `ZoomMtg.join()` inside the `success` callback of `ZoomMtg.init()`.